**Tap-mode dictation in Claude Code used to send my prompt when it timed out. Now the footer shows `text kept · enter to send`. Did my message go through?**

No. When the terminal footer shows `text kept · enter to send` or `dictation stopped`, the words sitting in the prompt are unsent. Press `Enter` to send them. In tap mode (tap to start recording, tap again to send), you can also resume a recording that stopped by itself to add words, as long as you haven't edited them.

You're remembering the behavior before v2.1.332. Back then, tap-mode recordings ended after 15 seconds with no recognized words or after two minutes, and Claude Code then sent the transcript if it had three or more words.